A third-year associate has little time between depositions and doesn't want a setup interview that asks how he reports to a board he will never meet. The litigation-legal plugin (anthropics/claude-for-legal on GitHub) avoids that through branching rules in its `/cold-start-interview` skill, which depend on the role the user picks.

His role, `firm-associate`, runs the Firm-associate path (Parts A–D), which covers case theory and seed briefs. It skips the in-house portfolio, outside-counsel and board-memo questions, as well as the solo caseload and economics questions. A company lawyer who picks `in-house` gets the In-house path instead (Pillars 1–3, with reserves and board memos), and the firm-associate and solo sections are skipped. Someone who picks `other` is asked for a one-sentence description, and the skill tells Claude to choose the closest branch.